Posting, replying, reacting, approving, scheduling, turning a post down and deleting are among the things a Bolta tool can do when Claude calls it. The moment just before such a call is the intended trigger for a skill that tells Claude to check with the user on Bolta actions that are public, approved, turned down or final. That skill is bolta-checks, which comes with the "Bolta for Social Media checks" plugin listed in the Claude plugin marketplace on claude.com.